Before asking Claude for a weekly company newsletter, Yuki, a founder, wants to know whether she will get a wall of bullet points or something closer to a real publication that she could read on Sunday evening.

Claude Academy's example shows what a detailed prompt can produce. Claude delivered the October 14-20 digest as an interactive HTML artifact, a page that is viewed and shared by link. It included:

- a lead story with a three-tier headline structure and key metrics
- section navigation: Briefing, Product, Customers, Company, Outlook
- interactive Chart.js charts
- article summaries with desk attribution and read times
- metric cards
- deal activity cards organized by outcome: closed, pipeline, lost

To aim for the same, Yuki enables Slack, Google Drive and Gmail in Settings > Connectors and asks Claude for an interactive publication with data visualizations and print-like design.